Nobody at the museum remembers why the audio guide's script generator sends four extra opt-in flags with every request. They were added one at a time to unlock early features while the service ran on Claude Opus 4.5.

Those flags are beta headers, and an upgrade to Claude Opus 5.6 is the moment to go through them. Claude Opus 5.6 doesn't need some beta headers, so Messages API code coming from Claude Opus 4.7, Opus 4.6, Opus 4.5 or Opus 4.1 should have the unneeded ones removed during migration. The step covers only headers that the model doesn't need, so each one gets checked individually.

To see what would break before editing anything, the developer can ask Claude:

```text
/claude-api list what breaks moving to claude-opus-5-6. Don’t edit code.
```

The cleaned-up requests should pass tests in a development environment before production traffic moves.